Writing a wrapper class for a fitness-coaching app, Priya needs to know what each step of starting, joining and leaving a call hands back, so that her error handling checks the right thing.

In the Zoom Video SDK for Windows, these steps are the Level 1 session and lifecycle methods on the root object, `IZoomVideoSDK`. The Zoom plugin's hierarchy guide in anthropics/knowledge-work-plugins gives their return types. `initialize(params)` and `leaveSession(end)` return `ZoomVideoSDKErrors`. `joinSession(context)` and `getSessionInfo()` return an `IZoomVideoSDKSession*`. `addListener(delegate)` returns void, and `isInSession()` returns a bool.

Priya's wrapper therefore inspects an error value after initializing and leaving, but receives a session pointer after joining:

```cpp
ZoomVideoSDKErrors err = sdk->initialize(params);
sdk->addListener(delegate);
IZoomVideoSDKSession* session = sdk->joinSession(context);
bool joined = sdk->isInSession();
```